**Four KMS denials in a row, but the key seems fine**

*Our on-call flagged exactly four access-denied events against the AWS KMS key that we gave Anthropic for Claude Enterprise. Nothing is broken on the Claude side. Incident or noise?*

Probably noise, and you can confirm it. With customer-managed encryption keys (CMEK) on Claude Platform and Claude Enterprise, each check that Anthropic runs on your key writes four expected access-denied errors to AWS CloudTrail. A check runs when someone verifies the key, attaches it to a workspace, or views it on claude.ai.

Before closing the ticket, confirm that each event has `requestParameters.encryptionContext.associatedData` equal to `Y21lay12YWxpZGF0aW9u`, `userIdentity.accountId` equal to `915198916910`, and your key's ARN in `resources.ARN`. All three must match, because any caller can set the first value.